**Must I edit network settings on every Managed Agents environment that uses an MCP tunnel?**

Only when the Claude Console tells you to. After you select an environment in the Create session dialog box, look below the **Environment** field. No warning means no change is needed. If a warning says that the environment blocks MCP servers, click **Edit environment**, which opens in a new browser tab. Under **Networking**, add the host from the server card's **Resolves to** line, such as `wiki.abcd1234.tunnel.anthropic.com`, to **Allowed hosts**. The recommendation is to leave **Allow MCP servers** unchecked. Click **Save**, then go back to the tab with the dialog box. MCP tunnels on Claude Platform are in research preview.